An analyst reading marketing data can ask five questions. Has the metric moved consistently up, down or flat over four or more periods? Where did it change direction, and what happened then? Do patterns recur by day of week, month or quarter? What caused a one-time spike or drop, and is it repeatable? Which metrics move first and predict later outcomes? These correspond to directional trends, inflection points, seasonality, anomalies and leading indicators, the trend identification checklist in the `/performance-report` skill of Anthropic's marketing plugin.